After tidying her agent's configuration, Ingrid finds that Claude no longer knows any of the instruction files her team wrote, though she asked for all of them. The files are Agent Skills (`SKILL.md` files), and the cause is an empty list of setting sources. The Claude Agent SDK discovers skills through the `user` and `project` sources. Default `query()` options load both, but setting `setting_sources` in Python or `settingSources` in TypeScript explicitly and leaving them out loads no skills, even when `skills` is `"all"`.

```python
# Skills not loaded
options = ClaudeAgentOptions(setting_sources=[], skills="all")

# Skills loaded
options = ClaudeAgentOptions(
    setting_sources=["user", "project"],
    skills="all",
)
```

The TypeScript fix has the same shape: Ingrid would replace `settingSources: []` with `settingSources: ["user", "project"]` and keep `skills: "all"`.